Three colleagues at an architecture firm have related needs. Ines is back from two weeks of leave and must catch up. Paul starts each morning wondering who mentioned him and what he owes people. Ruth, a partner, wants to look over the week's decisions and changed documents for each building project.

All three cases match the stated uses of the digest skill in Anthropic's Enterprise Search plugin, from the anthropics/knowledge-work-plugins repository. The skill's description reads: "Use when catching up after time away, starting the day and wanting a summary of mentions and action items, or reviewing a week's decisions and document updates grouped by project."

A digest here is a structured summary that Claude builds from recent activity in the user's connected tools. Ines, Paul and Ruth can use the same command, each choosing the time window that suits the need.